**Written submission or oral argument: a comparison from the brief-section-drafter skill**

Anthropic's claude-for-legal repository contains a litigation-legal plugin whose brief-section-drafter skill writes brief sections in house style. Its stated aim is a draft consistent with the case theory, in which each fact carries a cite, each case has been checked and each argument connects to the theory. A user starts it with `/brief-section-drafter` and a section name such as 'argument II', or with a request such as "argument section on [issue]". Because a filed document and a spoken argument are different crafts, the skill instructs Claude to find out which one the user needs before it drafts anything.

| | Written submission | Oral advocacy (rebuttal, closing, argument) |
|---|---|---|
| Character | Thorough | Strategic |
| Coverage | Cover the points | Pick the 3-4 points that matter most |
| Approach | Develop the authority and anticipate the responses | Lead with the strongest point, and concede or ignore the weak ones |

The skill gives two reasons for the narrower oral approach. One is how listeners retain an argument: "A tribunal remembers the first two minutes and the last two." The other is that the thoroughness expected on paper works against a speaker, since being "too thorough" in oral advocacy reads as unfocused.

Selection is also something the user gets to see. When the oral work responds to a multi-issue submission, the skill has Claude tell the user which issues it would press and which it would let go. The skill describes that list as "the draft of the strategy, not just the words."